`/pdf-viewer:sign`, the signing command of Anthropic's PDF Viewer plugin, includes a verification step after the signature image has been added to the PDF. It tells Claude to follow the placement with `get_screenshot` of that page and to show the result to the user. If the position needs changing, Claude is to adjust it with `update_annotations`.